**Q: Mid-session in Claude Desktop's Code tab I often ask for something unrelated. Can Claude spin that off instead of cluttering the current conversation?**

Nested sessions let Claude run a task separately. Added in Claude Desktop v2.42304.0 (2026-10-15) for local and SSH Code sessions, they allow Claude to start a task in a separate session. The new session appears under the original in the sidebar and reports back to it.

To choose what happens when you ask for an unrelated task, open Settings > Claude Code. At that release the feature was not yet in third-party deployments; nested sessions came to their Code tab in v3.1623.0 (2026-10-20).